**Were the Claude Code team's new ways of working all dictated from the top?**

Only some of them were. Fiona Fung, Director of Engineering for Claude Code and Claude Cowork, explained at Code w/ Claude SF 2026 that certain aspects were mandated as team principles, while others were left for small sub-teams, called pods, to figure out on their own. The mandated core was short: dogfood the product, keep the team flat, and kill processes that no longer work. Within those few rules each pod had a lot of agency. A pod could adapt how it used Claude to do triage, how it ran any planning rituals or standups, and which workflows got "Claudified" first.